**How many cron jobs does a Security posture feed into a SIEM actually need? I'd planned on one.**

Plan on two. Both read the Compliance API Activity Feed (`GET /v1/compliance/activities`), filtered to Security posture activities, and both run the same loop of paging through results and storing unseen `id` values. Only the window and the schedule differ:

- **Frequent run:** a look-back window of 4 hours, scheduled as often as your alerts need, for example every 5 minutes.
- **Daily run:** a look-back window of 15 days, once a day.

The windows exist because these activities can become queryable late, with a `created_at` in the past. Write the loop once with the window as a parameter, and deduplicate on `id`, since the runs overlap.